Leila runs a data pipeline whose agent pulls forty small configuration files from a Model Context Protocol (MCP) server, one request each. It also fetches an entire log file when only the last part matters. She asks a colleague whether the protocol will ever let her batch the first job and jump into the middle of the second.

Both questions fall under read semantics, one of the topics in the charter of the MCP Filesystems Working Group. The group plans to investigate which filesystem read semantics fit MCP Resources, the primitive that addresses content by URI. Two items are named: bulk reads of several URIs in one request, and whether the protocol can support a `seek` operation.

Neither is promised. The charter treats `seek` as an open question and bulk reads as something to investigate, with any outcome to arrive through Extensions Track SEPs (MCP proposals).